**Reading a beta request line by line**

The program below enables context editing, a beta feature of the Claude API, through the Anthropic Java SDK. It is a JDK 25 compact source file; the API calls are identical on Java 8 and later.

```java
import com.anthropic.client.AnthropicClient;
import com.anthropic.client.okhttp.AnthropicOkHttpClient;
import com.anthropic.models.beta.AnthropicBeta;
import com.anthropic.models.beta.messages.BetaMessage;
import com.anthropic.models.beta.messages.MessageCreateParams; // (1)
import com.anthropic.models.messages.Model;

void main() {
    AnthropicClient client = AnthropicOkHttpClient.fromEnv();

    BetaMessage message = client.beta().messages().create( // (2)
        MessageCreateParams.builder()
            .model(Model.CLAUDE_OPUS_5_6)
            .maxTokens(1024L)
            .addBeta(AnthropicBeta.CONTEXT_MANAGEMENT_2025_06_27) // (3)
            .addUserMessage("Hello, Claude")
            .build());
}
```

**(1) The import.** Look at the package name. Two classes are called `MessageCreateParams`. This one sits under `com.anthropic.models.beta.messages` and belongs to beta calls; the one under `com.anthropic.models.messages` is for non-beta requests.

**(2) The call path.** `client.beta()` gives access to most beta API features, which are released ahead of general availability for early feedback and testing. The result of this call is a `BetaMessage`.

**(3) The header.** A particular beta feature is enabled by adding its beta header with `.addBeta()`. For context editing, the constant is `AnthropicBeta.CONTEXT_MANAGEMENT_2025_06_27`. Lines (2) and (3) together are the two steps of a beta call: the beta path and the header.

If a different beta header has been released since your SDK version and has no constant, line (3) can take a value built from a string. The `of(String)` factory on `AnthropicBeta` accepts any string:

```java
AnthropicBeta beta = AnthropicBeta.of("some-new-beta-2026-01-01");
```

Pass that `beta` object to `.addBeta()` in place of the constant.